Claude Models on Google Cloud (Anthropic managed) provides threshold compaction, the automatic summarizing of older context, in beta for the Messages API and for Managed Agents. Models supported on both APIs:

- Claude Fable 5.2, 5.1 and 5
- Claude Mythos 5.2, 5.1 and 5
- Claude Opus 5.6, 5.5, 5, 4.8, 4.7 and 4.6
- Claude Sonnet 5.6, 5.5, 5 and 4.6
- Claude Haiku 5.5

Managed Agents also covers Claude Haiku 4.5. Claude Mythos Preview isn't listed for either API.